# Decision Guide: Argument or Question?

Authors of Claude Code slash commands have two ways to take input. Arguments are typed along with the command and read through placeholders such as `$1`. AskUserQuestion is a tool that asks the user multiple-choice questions, each option carrying a description. The command-development skill in the plugin-dev plugin of `anthropics/claude-plugins-official` advises using both within one command, each for the kind of input it suits.

**Does the user already know the value?** Pass it as an argument. A project name is the skill's illustration of such a known value.

**Is the choice complex enough that the options need explaining?** Ask it with AskUserQuestion. The skill offers three examples: which architecture pattern to follow, which technology stack to use, and which deployment strategy to adopt. Its stated reason is that these "require explanation, so questions work better than arguments."

**Does the command need both kinds?** Take the known value as an argument, then gather the explained choices through questions in the same command.

**Has the questioning become hard to follow?** For a flow that feels confusing, the skill recommends four remedies: ask fewer questions, group the related ones, explain what is happening between stages, and indicate progress through the workflow.

The skill sums up the division in its interactive-commands reference. With AskUserQuestion, a slash command becomes an interactive wizard that leads users through complex decisions, while plain arguments continue to provide clarity for straightforward inputs.